The `ver` claim tells you which format a Microsoft Entra token uses, and it is worth checking on a decoded sample before writing an Anthropic federation rule for Claude API access. With `ver` equal to `"2.0"`, a managed identity token has the claims below, where `sub` and `oid` hold the same object ID. With `ver` at `1.0`, as from a reused registration that emits v1.0 tokens, claim names and values differ.

```json
{
  "iss": "https://login.microsoftonline.com/<TENANT_ID>/v2.0",
  "sub": "9f8e7d6c-1a2b-3c4d-5e6f-...",
  "aud": "<APP_ID>",
  "oid": "9f8e7d6c-1a2b-3c4d-5e6f-...",
  "tid": "<TENANT_ID>",
  "azp": "<IDENTITY_CLIENT_ID>",
  "ver": "2.0",
  "exp": 1775527120
}
```